Whether real rates are accommodative or restrictive is one judgment that the LSEG Financial Analytics Plugin's macro and rates dashboard must include. The measure behind it is written as "real rate = nominal minus breakeven" and is computed at key tenors, with breakeven meaning breakeven inflation. Under the plugin's `/macro-rates` command, Claude is instructed to get the inflation data for the relevant currency by running a search and then a calculation with the LSEG tool `inflation_curve`.